Aisha, a freelance developer, has a bot that joins her client's Zoom session from a Linux machine, but she gets no sound from it. PulseAudio is installed, and she wonders what step she skipped.

The Zoom plugin's video-sdk/linux skill calls the PulseAudio configuration critical for audio in the Zoom Video SDK for Linux, and notes that the SDK requires PulseAudio for raw audio functions. Alongside the package, the skill sets up a small file, `~/.config/zoomus.conf`, containing a `[General]` line followed by `system.audio.type=default`. It also creates a log directory, `~/.zoom/logs`:

```bash
mkdir -p ~/.config
echo "[General]" > ~/.config/zoomus.conf
echo "system.audio.type=default" >> ~/.config/zoomus.conf

# Log directory
mkdir -p ~/.zoom/logs
```

The first `echo` writes the file with `>`, and the second appends the setting with `>>`. Aisha finds that the file is missing on her machine and runs these commands. For further audio trouble, the skill links a PulseAudio Guide.